One lapsed date is all it takes for requests over a Claude Enterprise MCP tunnel to stop working. The prevention is a reminder per expiring item, chosen according to the certificate option that your install uses. Three items can expire in the tunnel stack: the token that it connects with, the certificate that the server presents, and the certificate authority (CA). Together the connect token, server certificate and CA are called the tunnel credentials.